Months ago, Tomás turned off all tools from a connected server while his game studio tested its agent. He has now deleted that line from his Terraform file, expecting the tools to come back, and they remain off.

This matches how the Anthropic Terraform provider treats `tools.mcp_toolset.default_config.enabled` in the `anthropic_beta_bedrock_agent` resource, a Managed Agents agent on Amazon Bedrock. The attribute is a Boolean that controls whether tools from an MCP server are enabled by default, and it defaults to true if not specified. Removing it from the configuration, however, keeps the current value. Editing or moving the list entry can reset it, so the retained value may change later.

Tomás gets the result he wants by stating the value explicitly:

```terraform
tools = [{
  mcp_toolset = {
    mcp_server_name = "assets"
    default_config  = { enabled = true }
  }
}]
```

The server name `assets` is an example.